# Reply to the product team: two feature requests, scoped

Thanks for the tickets. Both can be built with the Anthropic TypeScript SDK (`@anthropic-ai/sdk`), and here is how.

**Request 1: tag a backlog of support tickets.** I suggest a Message Batch, an array of requests submitted together through `client.messages.batches`. We send it with `create()` and collect the output later with `results()`. Our existing tagging request can be reused as it stands, because the `params` of a batch entry are the same as those of a standard Messages API call. Each entry adds a `custom_id` to identify it.

```typescript
const batch = await client.messages.batches.create({
  requests: [
    {
      custom_id: "ticket-1",
      params: {
        model: "claude-opus-5-6",
        max_tokens: 1024,
        messages: [{ role: "user", content: "Tag this ticket: login page is blank" }]
      }
    }
  ]
});
```

**Request 2: reuse the prompt stored on our Model Context Protocol (MCP) server.** The ticket proposes the Claude API's `mcp_servers` parameter because the server has a URL. That parameter lets Claude connect straight to a remote server, and it suits cases where tools are all that is needed. We want a prompt, which points to the SDK's MCP helpers. The same would hold for resources, for a local server, or for more control over the connection.

The helper is `mcpMessages()` from `@anthropic-ai/sdk/helpers/beta/mcp`. It reshapes what a connected MCP client fetches into the `messages` parameter of a beta Messages call:

```typescript
const { messages } = await mcpClient.getPrompt({ name: "my-prompt" });
const response = await client.beta.messages.create({
  model: "claude-opus-5-6",
  max_tokens: 1024,
  messages: mcpMessages(messages)
});
```

One risk to plan for: a prompt containing a resource link or an unsupported MIME type makes `mcpMessages()` throw `UnsupportedMCPValueError`.